On a fresh clone of Anthropic's claude-quickstarts repository, a solutions consultant named Hamid tries to start the copilot-kit-ag-ui demo server for a workshop, and it refuses to boot. He has not yet created an agent or told the server which one to use.

The demo's `verify` skill lists this among its gotchas: boot requires an agent identity, and missing it is a deliberate boot failure. There are two ways to supply one. The first is a `claude-lock.json` file, which this command produces:

```sh
ant apply agents environments
```

The second is the three ID environment variables, `ANTHROPIC_ENVIRONMENT_ID`, `ANTHROPIC_AGENT_ID` and `ANTHROPIC_AGENT_VERSION`. Either source is enough, and the server fails only when both are absent. If Hamid wants to check the wiring without a live agent turn, stub values such as `env_x`, `agent_x` and `1` let the server boot.